A library's catalog chatbot has run on Claude Haiku 3 for a long time. When the model calls the branch lookup tool, the code compares the branch name to a stored list, character for character. After a trial switch to Claude Haiku 5.5, some lookups find nothing although the name looks correct in the logs.

A trailing newline is the thing to check. Messages API code moving from Claude Haiku 3.5 or Claude Haiku 3 to Claude Haiku 5.5 must allow for trailing newlines if it matches tool call string parameters exactly. Trimming the end of the value before comparing handles this.

Two further steps apply to these older starting models, on top of the changes required from Claude Haiku 4.5. The code must handle the `refusal` and `model_context_window_exceeded` values of `stop_reason`, the field that says why a response ended. The prompts also need a review.